A Claude Code slash command can bring the output of a bash command into its prompt. The author types an exclamation mark and then the command inside backticks, as in this example from the plugin-dev command-development skill:

```markdown
Current status: !`git status`
```

Including the contents of a file works differently: the path is prefixed with an at sign, in the form `@path/to/file`. The skill calls the first feature bash execution and the second file references.